# Comparing ways to shorten output on the Claude API: a trivia app with two screens

A trivia app built on the Claude API with Claude Haiku 5.5 has two screens. One shows the letter of the correct option for a multiple-choice question, and the other explains why that option is right. Shorter output arrives sooner, so both screens benefit from trimming, but they call for different tools.

| Technique | How it works | Weak point |
|---|---|---|
| Ask for concision | The prompt tells the model to be brief or to reduce its verbosity | It is a request and sets no hard limit |
| Limit sentences or paragraphs | "Explain in 3 sentences" | Also not a hard limit |
| Limit words | "Explain in 40 words" | Less effective, as LLMs count tokens and not words |
| Set `max_tokens` | The API ends the response at that token count | The cut can land mid-sentence or mid-word, and post-processing may be required |

**The answer screen.** This is the kind of task where a `max_tokens` cap usually fits best. With multiple-choice and short-answer responses the useful part comes right at the start, so a blunt cut at the end costs little. On Claude Haiku 5.5, leave room in `max_tokens` for thinking when you pick the number.

**The explanation screen.** A player reads this text to the end, and a severed sentence would be obvious. Put a sentence limit in the prompt instead of relying on the cap to shape the text.

Expect to try several versions. Prompt clarity, output quality and token count pull against each other, and settling on a balance may take experimentation: compare a two-sentence explanation with a four-sentence one before choosing.